# Troubleshooting: Long Claude API Agent Runs Cost Far More Than Short Ones

**Symptom.** An agent built on the Claude API handles short tasks cheaply, but tasks with many turns cost much more than their turn count seems to justify.

**Cause.** Cost in an agent loop does not scale in a straight line. Every turn carries the full conversation again, so each request is bigger than the last, and the cost of a task tracks approximately the square of its turn count.

**First fix.** Enable prompt caching before trying anything else, and leave it enabled for good. It belongs to the free wins, the changes that lower spend without lowering output quality. The others are input-token hygiene, loop hygiene, output-token hygiene and batch processing. Lower effort, tighter budgets, a different model or a multi-model architecture are tradeoffs that give up accuracy, so they wait until the free wins are in place.

**If caching is on and requests still contain the whole history.** That is expected behavior. Caching changes the billing of content already cached, moving it from the base input rate to the cache-read rate of the model being called. It does not shorten what is sent.

**If the `cache_control` markers were added ad hoc.** Redo the placement deliberately. These markers set cache breakpoints, and good placement rests on four things:

- the prefix-match invariant, under which the cache matches on a request's prefix;
- a classification of inputs by how stable they are across requests;
- established breakpoint patterns;
- avoidance of known anti-patterns, such as dynamic content placed above a breakpoint.